**I ticked Tool results in Claude for Government's content capture, but no tool output shows up in our collector. What's missing?**

Check **Telemetry traces** on the admin portal's **Config** page. The **Tool results** category of **Telemetry content capture** adds tool output only while traces are on, and traces are off by default.

**Telemetry traces** is a beta setting that adds traces, which let you follow the events of one request together. It applies to all products, and Claude Desktop needs version 1.22209.0 or later, since earlier versions ignore it. Traces carry message and tool content only for the categories selected in **Telemetry content capture**.

Leaving traces off doesn't guarantee that tool output stays out of telemetry: **Full requests and responses** can carry it with traces on or off.